**Memory stores and the Python, TypeScript, and Go workers**

Memory stores became attachable to Claude Managed Agents sessions running in a self-hosted sandbox on August 19, 2026. The SDK workers handled the file movement, and the release named three languages for them: Python, TypeScript, and Go. For every store attached to the session, the worker downloaded it into the sandbox at that store's `mount_path`. Changes that the agent made were then synced back to the store by the worker.